To compare wordings for a birthday-card greeting feature, a developer keeps a throwaway script that builds a client, sends one message to Claude and prints the reply. Editing and rerunning a program for each trial feels heavy for a single question.

Claude Platform's command-line tool, `ant`, sends the same kind of request straight from the terminal. The subcommand `ant messages create` makes a Messages API call and takes three flags here: `--model` names the model, `--max-tokens` gives the token limit, and `--message` supplies a message with a role and content.

```bash
ant messages create \
  --model claude-opus-5-6 \
  --max-tokens 1024 \
  --message '{role: user, content: "Write a greeting for a 40th birthday."}'
```

This call uses Claude Opus 5.6. The flags correspond to `model`, `max_tokens` and `messages` in the JSON body of a raw request. In the `--message` value, the whole object sits in single quotes, and `role`, `user` and `content` are unquoted.